**How do you test trust for a tunnel certificate you just issued?**

To learn whether a new `tls.crt` for an MCP tunnel in Claude Enterprise passes the trust check against your certificate authority's `ca.crt`, look for a single line of output: `tls.crt: OK`. It comes from the OpenSSL 3 command `openssl verify`. The hostname in the example is a placeholder, so put in one that belongs to your routes. Trust is one of three required results, along with hostnames and key.

```bash
openssl verify -CAfile ca.crt -no-CApath -no-CAstore -x509_strict -purpose sslserver \
  -auth_level 2 -verify_hostname docs.abc123.tunnel.anthropic.com tls.crt
```